**Why delete just the pod? Removing the parent resources seems more thorough. (Kubernetes, self-hosted Claude Managed Agents)**

Removing them takes the session's files along. On GKE, the `/workspace` volume goes with the `sandbox` object. On other Kubernetes, it goes with the `sandboxclaim` and `sandbox` objects. To stop the sandbox, leave those objects alone and delete only the pod:

```bash
kubectl -n cma delete pod "${POD:-${SANDBOX:?}}" --grace-period=1
```

Here `SANDBOX` holds the sandbox's name and `POD` holds the pod's name where it differs. An empty `POD` makes the command use `SANDBOX`.

A replacement pod can start after the delete. Pause the session's own agent beforehand, since a new sandbox can otherwise repeat the tool call. Don't add `--force`, which hides the pod and doesn't stop it.